**Q: Two clients of mine share one session, and both ask for task output. How do I tell which task a given reply belongs to? I'm using the TypeScript Agent SDK.**

Read `task_id` on the reply. Version 0.3.347 of the Claude Agent SDK for TypeScript added `task_id` to the `get_task_output` control response, specifically so that clients sharing a session can tell which task a reply is for.

Have each client compare the `task_id` in a `get_task_output` response with the task it cares about, and route or ignore the response accordingly. The field was added in 0.3.347, so the matching needs that version or a later one.